A team that has federated Cloud Run or Compute Engine to the Claude API with Workload Identity Federation (WIF) follows the same Anthropic configuration steps for Google Kubernetes Engine pods. Three things match across these environments: the `https://accounts.google.com` issuer, the `email` claim, and the token fetch URL. This holds when the pod's Kubernetes service account is bound to a Google service account through GKE Workload Identity, so that the GKE metadata server supplies the token.